**Self-test: true or false about the Claude Compliance API**

**1. A correctly paginated Activity Feed export never needs deduplication.**
False. Treat delivery as at-least-once. Correct pagination returns every activity, but retrying after a partial failure can bring back activities that are already stored. The activity `id` field is the deduplication key.

**2. An hour with chat messages and no `claude_chat_viewed` activities proves that events were lost.**
False. `claude_chat_viewed` and the other `claude_*_viewed` types depend on each app's loading pattern, so their absence does not on its own signal missing data. Confidence in completeness comes from the traversal plus the overlap or reconciliation pass used with window polling, the pattern that reads time-bounded windows of the feed.

**3. Prompts sent from Claude Console can be exported.**
False. The Compliance API leaves out prompt text and model responses from Claude Console and from Claude API workloads that authenticate with an API key. A flagged message returned by the Safety Cases API is the exception.

**4. A session can be listed while its transcript request fails with 503.**
True for local sessions, which run on users' machines. While an organization's customer-managed encryption key cannot be used, requests for local transcript content return 503 Service Unavailable and the session metadata continues to be listed.

**5. A screenshot shared in a session can be recovered from the transcript.**
False. Images and other binary content are not part of session transcripts, and neither are thinking blocks. User prompts, assistant responses, and tool activity are all that a transcript carries. In a local transcript, a placeholder `text` block appears where the binary content was dropped.